**We already have a CLAUDE.md. Should our Slack channel's preferences for Claude go in there too?**

Keep them apart. In Claude Tag, `CLAUDE.md` is for repository conventions, and channel memory is for channel conventions. `CLAUDE.md` is checked into the repository and loads only after Claude clones it, which happens when your message names a repository an admin has granted to the channel. Channel memory, the instructions Claude keeps for one Slack channel, is read in every session in that channel. A rule about the codebase fits `CLAUDE.md`. A rule about how the channel wants work delivered fits memory, and you add it by asking:

```text
@Claude remember for this channel: reports go out as tables
```